**How do I get Compliance Settings on Claude Platform on AWS?**

*We use Claude Platform on AWS. Do I send the same bearer-token request to api.anthropic.com to read our compliance settings?*

The path is the same, but the host and authentication differ. On Claude Platform on AWS, the Get Compliance Settings call (`GET /v1/organizations/compliance_settings`, a beta organization endpoint) goes to a regional AWS host and is signed with SigV4 using your AWS credentials:

```bash
curl https://aws-external-anthropic.$AWS_REGION.api.aws/v1/organizations/compliance_settings \
    -H 'anthropic-version: 2026-10-21' \
    --aws-sigv4 "aws:amz:$AWS_REGION:aws-external-anthropic" \
    --user "$AWS_ACCESS_KEY_ID:$AWS_SECRET_ACCESS_KEY" \
    -H "x-amz-security-token: $AWS_SESSION_TOKEN" \
    -H "anthropic-workspace-id: $ANTHROPIC_AWS_WORKSPACE_ID"
```

Here `--user` carries the access key ID and secret access key, `x-amz-security-token` carries the session token, and `anthropic-workspace-id` carries the workspace ID. The region appears in both the hostname and the `--aws-sigv4` value.